**Q: In the single-agent-loop-kit support-desk example, the diagnostics agent is told to care about ERR lines and treat WARN lines as background. Right?**

Right. The prompt for the device diagnostics specialist at Tamberwick Home, the made-up company in Anthropic's example, says:

```
Fetch the device log for the serial number. Error codes that matter are on ERR lines.
WARN lines are informational.
```

So the instructions run in order: get the device log using the serial number, take the error codes on ERR lines as the ones that count, regard WARN lines as informational, and then look up each error code found. The prompt is `examples/support-desk/app/prompts/diagnostics.md`, part of the "before" system that keeps its gaps for auditing, so it isn't meant for copying.